# Merge, split and rotate with pypdf: three recipes compared

Anthropic's `pdf` skill (`skills/pdf/SKILL.md` in the anthropics/skills repository) builds three operations from two pypdf classes. `PdfReader` opens an existing file, and `PdfWriter` collects pages for a new one. All three recipes save with `writer.write(output)` to a file opened in `"wb"` mode. They differ in how many readers and writers they create.

| Operation | Readers | Writers | Output |
|---|---|---|---|
| Merge | One per input file | One in total | `merged.pdf` |
| Split | One | One per page | `page_1.pdf`, `page_2.pdf` and so on |
| Rotate | One | One | `rotated.pdf` |

**Merging** creates the writer before the loop, so that every page of every input goes into it through `add_page`:

```python
from pypdf import PdfWriter, PdfReader

writer = PdfWriter()
for pdf_file in ["doc1.pdf", "doc2.pdf", "doc3.pdf"]:
    reader = PdfReader(pdf_file)
    for page in reader.pages:
        writer.add_page(page)

with open("merged.pdf", "wb") as output:
    writer.write(output)
```

**Splitting** moves the writer inside an `enumerate(reader.pages)` loop. Each page gets a fresh writer and its own file, named with `i+1`:

```python
reader = PdfReader("input.pdf")
for i, page in enumerate(reader.pages):
    writer = PdfWriter()
    writer.add_page(page)
    with open(f"page_{i+1}.pdf", "wb") as output:
        writer.write(output)
```

**Rotating** changes the page before adding it. The call `page.rotate(90)` turns it 90 degrees clockwise, and the skill's example applies this to `reader.pages[0]`:

```python
reader = PdfReader("input.pdf")
writer = PdfWriter()

page = reader.pages[0]
page.rotate(90)
writer.add_page(page)

with open("rotated.pdf", "wb") as output:
    writer.write(output)
```